Hoping to cut costs, the maintainer of a crossword-construction tool changed what Claude shows while reasoning. Users now see a few brief status lines in place of a longer summary. She assumed that fewer visible words would mean fewer tokens to pay for.

The brief lines are thinking titles, a beta Messages API feature requested by streaming, setting `thinking.display` to `"titles"`, and sending the `thinking-display-titles-2026-12-01` beta. Titles replace the summary in each thinking block and tell the user what Claude is working on.

They are a display choice, and the developer still pays for the full thinking tokens. Counting the words in the titles gives no measure of that cost. Claude Platform's thinking pricing guidance shows how to measure thinking tokens, and her estimate should rest on that measurement. The reason to keep titles is the progress they show to waiting users.